**`Auto mode needs a newer version of Claude Code`**

This error tells you that the API refused a request Claude Code made in auto mode. The message starts with these words:

```text
API Error: 400 Auto mode needs a newer version of Claude Code
```

It has two possible causes. One is that the Claude Code version is below the minimum the API accepts. The other is that the request is missing auto mode's server-side check. Despite the wording, an outdated version is therefore not the only explanation for this 400.